**If I ask Claude to open a pull request through Claude Tag, whose name ends up on it? Mine?**

Claude's. Claude Tag gives Claude its own GitHub identity, called the Claude GitHub App. When Claude opens a pull request from a channel or a DM, that pull request is authored by Claude rather than by a person. To set this up, an admin links GitHub once for the Claude organization and then chooses which repositories Claude can use in each workspace and channel. GitHub access is only needed if a team will hand Claude code work such as branches, pull requests, review, or CI follow-up.